An identifier shaped like `drm_...` names a dream, the asynchronous memory-store reorganization job in the Claude API's Dreams API (research preview). When you want to cancel one, that string goes into the URL between `/v1/dreams/` and `/cancel`. The slot it fills is the path parameter `dream_id`, and the Cancel a Dream endpoint has no other path parameter.